**Q: We've been on Shopify for years and keep stock in more than one place. My understanding is that we can hook our current store up to Claude rather than build a new one. Have I got that right?**

You have. People who already have a Shopify store can connect it to the Shopify plugin for Claude, which is listed in the Claude marketplace. Once the store is connected, the plugin can be used to manage inventory across locations, which matches your setup with stock in several places. It also lets you create discount codes, review orders and customer details, and pull analytics on your store's performance. Tools named for these jobs include `get-inventory-levels`, `set-inventory`, `create-discount`, `list-orders`, `list-customers` and `run-analytics-query`.